**Is there a per-user or read-only setting on custom Skills? I'd like Alice's Skill hidden from Bob, and both are users of my Claude app.**

Custom Agent Skills on the Claude API aren't scoped to an end user, a conversation or a session. The workspace decides access. Once a Skill is uploaded, any API key with access to that workspace can read it, use it and delete it, and the same holds for every other custom Skill there. If Alice's and Bob's Skills share a workspace, the key that serves Bob can reach Alice's Skill too. To keep them apart, put them in separate workspaces and access each one only with keys scoped to that workspace.